Eight sections, always in the same sequence, take a business owner from profit to a payment amount. A header comes first, followed by a year-to-date (YTD) snapshot. Self-employment tax and the federal income tax estimate follow and lead to the total estimated annual liability. After that come the quarterly payment and a safe harbor note, and a list of assumptions is last. This is the layout of the quarterly estimated tax summary defined by tax-season-organizer, a skill in Anthropic's Small Business plugin.